**Honestly, letting an AI run code by itself makes me a little nervous. How much say do I have once Claude gets going?**

You stay in control of code execution and file creation. The feature can be turned on or off at any time. While Claude works, it gives user-friendly summaries of its actions so you can see what it's doing, and you can stop it at any moment. You can also review and audit the actions Claude took within the sandbox, its isolated computing environment. Anthropic recommends monitoring Claude's work while using the feature. On Team and Enterprise plans, organization owners can enable or disable it for the whole organization.